Claude Code's auto mode auto-approves read-only actions and file edits in your working directory, without sending them to its classifier model. Writes to protected paths are excluded. Two cases prompt you: a write inside the working directory that the symlink check resolves to a location outside it, and a read from a network path. Sessions with server-side classifier review work differently, because file edits and read-only shell commands wait for that review and are blocked if it flags them.